Priyanka runs product research at a meal-kit company, and she already does much of her thinking in Claude. Her customers' opinions, however, live somewhere else, and she wants to question that material from the same chat where she drafts her plans.

Enterpret is a listing in the Claude marketplace meant for this job. It connects Enterpret to Claude so that a user can analyze customer feedback and voice of customer data, meaning what customers themselves have said, inside Claude. The listing's tagline is "Get answers from unified feedback of your customers." To set it up, Priyanka opens the Enterpret page in the marketplace and selects "Add to Claude." Once Enterpret is connected, her questions about customer feedback can be asked in Claude.